`results_url` is `null` in the example response to a cancel call on Claude's Message Batches API, and so is `ended_at`. The object has the type `message_batch`, is in the `canceling` state and has a timestamp in `cancel_initiated_at`. Its `request_counts` list 2 requests as `processing` and 0 as `canceled`.

```json
{
  "id": "msgbatch_013Zva2CMHLNnXjNJJKqJ2EF",
  "type": "message_batch",
  "processing_status": "canceling",
  "request_counts": {
    "processing": 2,
    "succeeded": 0,
    "errored": 0,
    "canceled": 0,
    "expired": 0
  },
  "ended_at": null,
  "created_at": "2024-09-24T18:37:24.100435Z",
  "expires_at": "2024-09-25T18:37:24.100435Z",
  "cancel_initiated_at": "2024-09-24T18:39:03.114875Z",
  "results_url": null
}
```